All 500 of one engineer's pathological PDF test cases were handled by Wiz's new Go library after about ten hours of iterative development, and a single hour of prompting had already produced basic functionality that worked on hundreds of test files. Wiz engineer Liron Levin tried this port of the Python library pypdf on a Saturday, according to Anthropic's customer story. He picked his tool for its contextual understanding and said, "Its problem-solving abilities are on another level compared to other tools." The tool was Claude Code.